A community theatre's volunteer publicist, Dmitri, has four chores before opening night. He has to line up announcements to go out on set dates, keep the theatre's account connections in order, put rehearsal photos and clips online, and see afterwards how the posts performed. He wonders whether a single tool covers the whole list.

The iHatePosting plugin, listed in the Claude marketplace, names four uses that match his chores: scheduling posts, managing integrations, uploading media, and tracking analytics. His timed announcements fall under scheduling, the account connections under managing integrations, the photos and clips under uploading media, and the performance check under tracking analytics. According to its listing, the plugin is a social media automation skill for the iHatePosting CLI (command-line interface), so all four kinds of work are carried out through that tool.